**Self-test: predict the response**

These exercises concern dreams in Claude Managed Agents, a research preview feature. A dream is an asynchronous job that reorganizes a memory store into a new output store, using past sessions as evidence. Its `status` is `pending` while queued, `running` while the pipeline processes, and finally one of three terminal values: `completed`, `failed` or `canceled`. Calls are shown in the Python SDK.

1. *`client.beta.dreams.cancel(dream.id)` on a `pending` dream.* The dream becomes `canceled` immediately, as a `running` dream would.
2. *The same cancel call sent again.* Nothing changes and no error results, since canceling a `canceled` dream is an idempotent no-op.
3. *Cancel on a `completed` dream.* The API returns 400, and it does likewise for a `failed` dream.
4. *`client.beta.dreams.archive(dream.id)` on a `running` dream.* The API returns 400. Cancel first, then archive.
5. *Archive on a `failed` dream.* It succeeds: `archived_at` is set and `status` still reads `failed`. Any terminal dream can be archived.
6. *Archive sent twice.* The second call is an idempotent no-op.
7. *An attempt to restore the archived dream.* There is no unarchive operation.
8. *Archiving the input memory store while the dream is `running`.* The 400 guard from exercise 4 does not apply, because it covers only archiving the dream. The dream fails with `input_memory_store_unavailable`, and deleting that store has the same result.
9. *Deleting an input session mid-run.* The dream fails with `input_session_unavailable`.

Exercises 8 and 9 describe changes made by you or other code. The dream itself never deletes or modifies its inputs.